Ahmed, a site reliability engineer, has been told to get Claude Code sessions running on his company's compute. Before he reads anything else, he wants to know what he will actually be deploying.

For Claude Code self-hosted environments, the answer is a set of runners. A runner is a long-lived process that the organization deploys on its own infrastructure. Runners pick up sessions and start a Claude Code process for each session. So when a developer at Ahmed's company starts a session, one of the runners takes it and launches a Claude Code process to handle it. Runners can be operated in either of two modes, fixed or on-demand. Ahmed's first planning item is therefore the runners themselves, the processes that let sessions execute inside the company's network.